`qodo-get-rules` is a skill in the Qodo plugin for Claude Code that fetches the coding rules most relevant to the current task. It finds them with semantic search, which matches on meaning. When code is about to be written, edited, or refactored, the skill sends a query to Qodo's rules database and returns the applicable standards, ranked by relevance.